**Keeping Claude Code from finishing until unit tests are checked**

To have the test suite checked each time Claude finishes responding, two pieces are needed in Claude Code. The first is a permission allow rule like `Bash(npm test *)`, which lets the check run the tests. The second is a subagent attached to the `Stop` event, which is an agent hook:

```json
{"hooks": {"Stop": [{"hooks": [{"type": "agent", "prompt": "Verify that all unit tests pass. Run `npm test` and check the results. $ARGUMENTS", "timeout": 120}]}]}}
```

Claude Code puts the hook's JSON input where `$ARGUMENTS` appears. The agent type is experimental, so its behavior and configuration can change; production setups should favor command hooks.